A commercial banker at a regional branch has a loan request from a family-owned manufacturer. Before he can weigh it, he needs the borrower's statements laid out, the ratios calculated and a written case prepared for approval.

For this work, Anthropic's Claude for Financial Services operates directly in Excel. It drafts credit memos (the written case for a loan) and underwriting models, and it covers financial spreads and covenant analysis. A spread lays out a borrower's financial statements in a standard form, and covenants are the conditions attached to a loan.

The roles are split. Claude pulls spreads, runs ratios, and structures the writeup, while the banker owns the credit decision. He would review the draft in his workbook and decide for himself whether the manufacturer gets the loan. Anthropic marks this use as best for commercial banking.